Video generators and open-ended drafting tools are content-generation products that Claude Platform lists as typical promptable offerings, a classification based on what end customers can do. A video generator takes any scene the end customer describes and returns a video of it. An open-ended drafting tool lets the end customer request a document and then direct edits to any part of it, producing text on any subject the customer steers it to.